**Does the output of the scripts Claude runs in programmatic tool calling live under some separate storage policy, or does it stick around indefinitely?**

Neither. Programmatic tool calling, the Claude Platform feature that lets Claude call your tools from code it writes, is built on the code execution infrastructure and uses the same sandbox containers as the code execution tool. Container data is retained for up to 30 days, and that period covers execution artifacts and outputs. The feature is not eligible for zero data retention, and it is not HIPAA eligible. These terms apply to `/v1/messages` requests that include the `code_execution` tool, which programmatic tool calling requires at version `code_execution_20260120` or later.